If Claude Desktop on Windows rejects the path of an OpenSSH client installed per user, the sign is the variable `%LOCALAPPDATA%` appearing in the `ssh:` line of the error details. Those details belong to the card "Ask your IT team to fix the configured SSH program", and the `ssh:` line is read when no `Claude needs:` line is present. The reason for the rejection is recorded in a log. In Claude Desktop's logs directory, search `ssh.log` for `sshClientPath begins with` and use the last match. Per-user paths in `sshClientPath` need Claude Desktop 4.4212.0 or later.